**Q: Zoom Contact Center integrations have to live inside the Zoom client, right?**

No. The Contact Center architecture in the partner-built Zoom plugin for Claude (in Anthropic's knowledge-work-plugins repository) lists three options in its Integration Surface layer, which is the layer describing where an integration runs. Only one of the three sits inside the Zoom client:

- A **Zoom Contact Center App**, which is a webview embedded in the Zoom client.
- The **Web SDK/Campaign SDK**, used on external sites.
- The **Android/iOS native SDK**.

A team can therefore build on its own website or in a native mobile app. The plugin's four-layer architecture pattern is meant to work across all of these app, web, and mobile integrations.